A directory website compares AI services feature by feature, and its developer is filling in the record for reading PDFs with Claude. The form has three fields left: whether a no-retention option exists, any caveat, and which URL path the answer refers to. A plain yes/no checkbox was the original design.

A checkbox alone would lose part of the answer. Claude's PDF support is eligible for zero data retention (ZDR), and restrictions apply to the group of models that Anthropic calls Covered Models. The endpoint to which the PDF data handling eligibility applies is `/v1/messages`, the Messages API.

An accurate record reads:

- Zero data retention: eligible
- Caveat: restrictions apply to Covered Models
- Applicable endpoint: `/v1/messages`

If the directory also lists HIPAA status, that entry has a separate condition: eligibility applies to PDFs sent inline through the Messages API, not through the Files API.